A privacy policy for an AI tool, such as Anthropic's policy for Claude, tells a user what the provider does with their material. It does not settle what a scientist is allowed to share. The Claude Academy course AI Fluency for Scientists (beta) points out that this is decided by the scientist's institution, funders and data agreements, and that their rules may be stricter than the policy.